**Code Review: `run_prompt` and `run_test_case`**

Under review are two Python functions from an eval pipeline modeled on the Claude Academy course "Building with the Claude API". An eval pipeline runs test cases through Claude and scores the responses.

```python
def run_prompt(test_case):
    """Merges the prompt and test case input, then returns the result"""
    prompt = f"""
Please solve the following task:

{test_case["task"]}
"""
    messages = []
    add_user_message(messages, prompt)
    output = chat(messages)
    return output


def run_test_case(test_case):
    """Calls run_prompt, then grades the result"""
    output = run_prompt(test_case)

    # TODO - Grading
    score = 10

    return {
        "output": output,
        "test_case": test_case,
        "score": score
    }
```

**On `run_prompt`.** The function has a single job. It places `test_case["task"]` in the template, adds the prompt to an empty `messages` list with the course's `add_user_message` helper, and returns the output of the `chat` helper. No change is needed to that structure.

**On the template text.** "Please solve the following task:" gives Claude no instructions about format. Expect answers that are wordier than the evaluation needs. This is acceptable for a first version, and it should be addressed when the prompt is refined in later iterations.

**On `run_test_case`.** It delegates the call to `run_prompt`, performs the grading step, and returns a dictionary that keeps the response, the input case and the score together.

**On `score = 10`.** Approved for now as a way to exercise the pipeline before grading exists. Nobody should draw conclusions about Claude's performance from these scores until real evaluation logic takes the place of the constant.